**So Prosper Global's main hope is that AI's benefits reach local groups instead of staying with big NGOs. Did someone there actually say that?**

Yes. Nayid Orozco, AI Solutions and Delivery Manager at Prosper Global, said it in a Q&A with Anthropic about the organization's use of Claude. The exact words were: "The way we most want to influence where AI goes in humanitarian work is pushing the benefits outward to local actors, rather than keeping them inside large organizations." Orozco is responsible for the Claude deployment at Prosper Global, a humanitarian organization that runs more than 200 programs across 35+ countries and works with a wide range of mostly local partners.